Passing a bogus `parent_id` to the Zoom MCP tool `create_file_with_content` was seen to fail, in one observed case, only after the call got through to the Zoom API behind the MCP server. Dropping the faulty argument, or swapping in a valid value, and repeating the call is the remedy that the Zoom plugin for Claude documents. An invalid argument rejected at that stage surfaces as the upstream error `400 invalid param`.